**`onSubmit` and `onInput` on a multi-line `Input` in a Claude Code mod**

`onSubmit` and `onInput` are callbacks of the `Input` text field in a Claude Code mod. When the field holds several lines, which happens with `rows` set to 2 or more, both callbacks receive the whole text with its lines joined by `\n`.

```javascript
let note = ''

Input({
  key: 'note',
  label: 'Note',
  placeholder: 'Write a note',
  rows: 4,
  onSubmit: (text) => {
    note = text
  },
})
```

Multi-line fields need Claude Code v2.1.301 or later and draw in the terminal and the Desktop app. The VS Code extension keeps the field at one line.